Priya, a front-end developer, keeps a second terminal window open while Claude Code reworks her checkout form. Every minute she switches over and reruns her version-control diff to see what has changed so far.

Claude Code 2.1.260, released on September 3, 2026, added a diff panel that covers this need. In fullscreen mode, the panel opens beside the conversation and shows uncommitted changes, meaning edits not yet committed to the repository, as Claude makes them. Priya can read the conversation and the edits side by side without leaving the session.

She turns the panel on or off with one slash command:

```
/diff
```

The side-by-side panel was introduced for fullscreen mode, so she needs to be working in that mode. Running `claude --version` shows her whether the installed version is 2.1.260 or later.